**If/else in an Agent Skill: can the instructions branch on what a script finds?**

They can. An instruction file in an Agent Skill (markdown guidance bundled with scripts that Claude can run) may tell Claude to run a check first and pick the next step from its result.

Anthropic's PDF form example works this way. The instruction file `pdf/forms.md` says that before filling out a form, Claude should check whether the PDF has fillable form fields by running this command from that file's directory:

```bash
python scripts/check_fillable_fields <file.pdf>
```

Depending on the result, Claude goes to either the "Fillable fields" or the "Non-fillable fields" instructions and follows them. The script supplies the finding, and the markdown holds a named set of steps for each outcome.